AI Fluency for Scientists (beta) on Claude Academy is organized into six sections, in this order:

1. Lay the groundwork
2. Give AI the context and goals it needs
3. Build good habits for working with AI
4. Learn to work agentically
5. Find the edge of Claude's evolving capabilities
6. Set benchmarks for the progress that matters to you